**Q: If I ask Claude to invent test tasks for my prompt evaluation, what should that request say?**

Claude Academy's "Building with the Claude API" course uses this Python prompt for its AWS example:

````python
prompt = """
Generate an evaluation dataset for a prompt evaluation. The dataset will be used to evaluate prompts that generate Python, JSON, or Regex specifically for AWS-related tasks. Generate an array of JSON objects, each representing task that requires Python, JSON, or a Regex to complete.

Example output:
```json
[
  {
    "task": "Description of task",
  },
  ...additional
]
```

* Focus on tasks that can be solved by writing a single Python function, a single JSON object, or a single regex
* Focus on tasks that do not require writing much code

Please generate 3 objects.
"""
````

The prompt does four things. It explains what the dataset will evaluate, shows example output in a JSON block, limits tasks to a single function, object or regex without much code, and asks for 3 objects.